**The connection died while I was posting a tool result, and I can't tell whether the server received it. Will the agent give up on that call?**

The call goes on waiting until it has a result, so send it again. In a Claude Managed Agents (beta) session with async tools, where the agent works while its tool calls run, resending is the right move after three kinds of failure: a network error like yours, a 429, or a 5xx status. You don't have to work out whether the first attempt landed, because a second result has no effect on the call. Resend the `user.custom_tool_result` event you already have; the tool itself should still run only once.